Under the fund-health rules of Anthropic's Claude for Financial Advisors plugin, the running skill decides where fund-health content is placed. A skill is one of the plugin's workflows, written as plain instructions, and fund-health content is a connected platform's health flags on the funds held plus the fund ideas beside them. The read that returned the content does not change its placement. A flag from a further read goes to the same place as one from the fund-health read, and not into the further read's own write-up.